**Sign-in and provider limits of `/desktop`**

`/desktop` moves a Claude Code terminal session into the Claude Desktop app, and its availability depends on how the user signs in. With a Claude Console account or an API key, it requires Claude Code v2.1.347 or later, or v2.1.339 or later when feature-flag fetching is on. With those two sign-ins, the command isn't available through an LLM gateway. It isn't available at all on a third-party provider or in a Claude apps gateway session.